**Predict the outcome: five exercises on streamed refusals**

Each exercise uses a Claude SDK's client-side refusal fallback middleware (beta) on a streaming Create a Message call in the beta namespace. A credit token is a token that some refusals carry and that the middleware sends with the retry.

**1. A Go client is refused before any output, with no token.**
The middleware retries. Go shares this behavior with Python and PHP. A TypeScript, C#, Java, or Ruby client would hand you the refusal.

**2. A Python client is refused after two paragraphs, with no token.**
You get the refusal. None of the SDKs retries a tokenless refusal that comes partway through.

**3. A Ruby client is refused after two paragraphs, with a token.**
All seven SDKs retry when a token is present. If this refusal allows continuation, the fallback model extends those paragraphs. Should the API reject the continuation form, the middleware makes one attempt without it.

**4. The list has three entries, and the first entry's request fails.**
The middleware passes over that entry and gives the token to the second. If the second and third fail as well, your code receives the refusal.

**5. A PHP client fell back mid-stream in a turn holding a thinking block and an unanswered `tool_use` before the `fallback` block. The next streaming request includes that turn. What remains for you to remove?**
The thinking block. `RefusalFallbackMiddleware` drops the `fallback` block and, on streaming requests, unanswered `tool_use` blocks. With Python, TypeScript, or Ruby, both the thinking block and the `tool_use` would be yours to omit. The PHP clients for Amazon Bedrock (`bedrock-mantle`) and Microsoft Foundry have no beta namespace, so there you write the retry yourself.